Before the web fetch tool on Claude Platform will retrieve an address, that address has to have been mentioned already. A user may have typed it, one of your client-side tools may have returned it, or a prior web search or web fetch may have surfaced it. This limit exists for security. If none of those happened, or if the only mention came from a source turned off through the tool's `url_sources` parameter, the fetch ends with `url_not_in_prior_context`.